**Q: A colleague told me we can try Qode's Tracy AI Interviewer without paying for the first few results. Is that right, and how many?**

Your colleague is right. The Claude marketplace listing for Tracy AI Interviewer, Qode's plugin for one-to-one AI video and audio interviews, says: "Your first 3 interview results are free." The free allowance is counted in interview results. A result is what you read for a participant: whether they completed the interview and a summary of their answers against the fields you chose. You will need a Tracy AI Interviewer account, which signing in from Claude for the first time creates.